**What does an Access Transparency log verifier actually anchor its trust in, if every byte comes from Anthropic's API?**

Two things that you hold yourself. One is the log's origin string, which you derive from your organization UUID as `axt.anthropic.com/<your organization UUID>`. The other is the checkpoint (the signed statement committing to the log's entries) that you saved on your previous run. Verification of the transparency log, which is in beta, runs on your own infrastructure, and whatever the Compliance API returns stays untrusted until it verifies against both.

That is why the last step of each run is to save the checkpoint you verified, along with a record of every event you verified. Those files are your evidence, and the next run starts from them.